# Worked example: a Claude Sonnet 5 coding agent that checks its work on screen

A team builds a coding product on Claude Sonnet 5. The agent edits an application and then looks at the result. The team has three things to settle.

**How the agent runs.** To get the most performance and token efficiency from Claude Sonnet 5 in a coding product, the team sets effort (the parameter that trades capability against token spend) to `high` or `xhigh`. It also adds an auto mode and removes check-ins that users did not need to answer, so fewer human interactions are required.

**What the first message holds.** An early trial opened with "the signup form is broken" and added details over four more messages. Underspecified requests delivered piecemeal like this tend to reduce token efficiency on Claude Sonnet 5 and sometimes performance. The team rewrites the opening turn to hold the task, the intent, and the constraints:

```text
Task: make the signup form show an error when the email field is empty.
Intent: users currently submit the form and see a blank page.
Constraints: keep the existing layout and add no new dependencies.
Open the signup page afterward and confirm that the error appears.
```

A clear and accurate brief at the start helps maximize autonomy and intelligence, and it limits the extra tokens spent after user turns.

**Which tool does the checking.** The signup check takes place inside a webpage, which matches the browser use tool, `browser_toolset_20260801`, supported on Claude Sonnet 5. The team also ships a desktop client. For that it turns to computer use, which Claude Sonnet 5 supports through the `computer_toolset_20260801` toolset and the `computer_20251124` tool version.